`enforceConsoleSignInOrgList` changes what Claude Desktop on 3P does with a Claude Console sign-in from an organization missing from the Required organization list. Off or unset, the sign-in works and main.log gets a configuration warning. On, chats, tasks and Code do not start on that sign-in. The app also renews the saved sign-in with Anthropic at each launch, and no session starts if renewal fails. The key is set in an MDM profile that sets `forceLoginOrgUUID` and uses the Anthropic (Claude API) provider.